A finance manager at a games studio is drafting next quarter's budget. The studio already pays for a Team plan, and she has penciled in zero extra cost for the automated reviews and fixes the developers want on their GitHub pull requests, assuming the plan's included usage absorbs them.

That assumption needs correcting. The tools are the Claude Ship agents: Code Review, plus PR Steward and Claude Approvals, both in public beta. Each agent is billed on token usage, and the charges go through the organization's usage credits, separately from the usage included in the plan. The same holds on Enterprise. She should give Claude Ship its own budget line funded by usage credits. PR Steward has no spend limit of its own until someone sets one, so setting that limit belongs in the rollout plan.